**My MCP server's question gets answered too slowly in Claude Code non-interactive mode, and the tool call times out. I want ten minutes, so do I set `timeout` to 600?**

No, `timeout` is in milliseconds, not seconds. Ten minutes is 600000. Put the value in that MCP server's configuration entry:

```json
"timeout": 600000
```

This helps when the server asks for input through elicitation during a tool call and the call's time limit runs out before the answer arrives. Claude Code reports that case as `timed out after <N>s`, and from v2.1.310 the message adds that the server's question got no answer. A longer limit gives the answer more time, but something still has to provide it, such as an `Elicitation` hook.